**My script reads `full_name` from each Compliance API group member and comes up empty. Did I pick the wrong field?**

You picked the wrong endpoint for it. A record from List Compliance Group Members (`GET /v1/compliance/groups/{group_id}/members`) includes `user_id`, `email`, `created_at` and `updated_at`:

```json
{
  "user_id": "user_01WxYzAbCdEfGhJkMnPqRsTu",
  "email": "priya@example.com",
  "created_at": "2025-06-01T10:00:00Z",
  "updated_at": "2025-06-15T14:30:00Z"
}
```

To get the name, look the person up in the organization users list (`GET /v1/compliance/organizations/{org_uuid}/users`), whose records include `full_name`. Match the member's `user_id` against the user record's `id`. Both calls require the `read:compliance_user_data` scope on your Compliance Access Key.